A freelance consultant builds staff offboarding scripts for several clients. One client asks her to automate taking departed employees out of their team groups in Claude, and she wants to know whether the script she wrote for another company will carry over.

Her first question should be what kind of organization the client has. Her script calls Remove RBAC Group Member, `DELETE /v1/organizations/rbac_groups/{rbac_group_id}/members/{user_id}`, which belongs to the RBAC Groups API of the Claude API. That API is available only to Claude Enterprise organizations. If the client runs Claude Enterprise, the endpoint is available to it; otherwise it is not. Even for an Enterprise client, the call cannot touch membership of groups provisioned by an identity provider, whose source type is `"scim"`.